Wei, a solutions architect, was asked whether his company's very large repository was a reasonable fit for Claude Code or would need special handling. He wanted a short test that he could apply before scheduling a pilot.

Anthropic's May 14, 2026 article on Claude Code in large codebases supplies three criteria. Claude Code is designed around conventional software engineering environments in which engineers are the primary codebase contributors, the repository uses Git, and code follows standard directory structures. Anthropic says that most large codebases fit this mold.

Wei can check each condition in turn by asking who mainly contributes to the code, which version control system holds it, and how the folders are laid out. If all three match, his environment is the conventional setup that Anthropic's guidance assumes. Non-traditional setups require additional configuration work, according to Anthropic.